**Q: Our team mixes Macs, Ubuntu desktops and two Windows laptops. Can one onboarding command install the `ant` CLI for all of us?**

One script covers all of you, provided the Windows users run it inside Windows Subsystem for Linux (WSL):

```bash
curl -fsSL https://platform.claude.com/install/ant.sh | sh
```

It installs Anthropic's `ant` CLI on macOS, Linux and WSL. Add a warning to your onboarding notes for the Windows laptops: anyone who signs in with `ant auth login` inside WSL should also run their code inside WSL. That is how the code, for example a Claude Managed Agents (beta) script, finds the sign-in.